**I uploaded my image with the Files API. Now what?**

*The upload worked and I have an ID back. Do I still have to include the base64 data when I ask Claude about the image?*

No, the file ID goes in place of the image. In the image block of your Claude API message, set the `type` inside `source` to `"file"` and put the ID in `file_id`. The block's outer `type` stays `"image"`. This Python code shows the upload and then the block, with `client` as your Claude API client:

```python
with open("vision-example.jpg", "rb") as f:
    uploaded = client.files.upload(
        file=("vision-example.jpg", f, "image/jpeg"),
    )

image_block = {
    "type": "image",
    "source": {"type": "file", "file_id": uploaded.id},
}
```

Put this block in the message's `content` list, ahead of the text block that holds your question.